**user.email as the fix for an Okta SSO/SCIM email mismatch**

`user.email` holds the canonical email address in Okta, and mapping both SCIM and SSO to it is the safest fix for an email mismatch in a Claude Enterprise plan or Console organization. In Provisioning → To App → Attribute Mappings, set the email (or `userName`) source to `user.email`. Under Sign On, set the SAML email attribute in SAML Settings → Attribute Statements, or the OIDC email claim in OpenID Connect ID Token → Claims, to the same field. Click "Save." Update both sides, and verify the email field is populated for everyone.